Two vendors have given a retail developer web addresses for their MCP servers, one for inventory and one for shipping, and the inventory server expects a token. He pasted in just the URLs and needs to know what else is required.

For servers reached by URL, the TypeScript Agent SDK has `McpHttpServerConfig` and `McpSSEServerConfig`. Each requires two fields: `type` (`"http"` for the first, `"sse"` for the second) and `url`. Unlike the stdio shape, where `type` is optional, these cannot omit it. Both accept the same optional fields: `headers` (a `Record<string, string>`), `timeout` (a number) and `alwaysLoad` (a boolean).

```typescript
mcpServers: {
  inventory: {
    type: "http",
    url: "https://inventory.example.com/mcp",
    headers: { Authorization: `Bearer ${token}` }
  },
  shipping: { type: "sse", url: "https://shipping.example.com/sse" }
}
```

The token travels in `headers`, and the shipping server needs only the two required fields.